Two mid-session changes look similar but have opposite answers in Claude Managed Agents (beta). Pointing a running session at different GitHub repositories is not possible: repos remain attached as long as the session lasts, and a different set calls for a new session. Giving an already mounted repo a fresh Personal Access Token is possible while the session keeps running. The call for that rotation is `client.beta.sessions.resources.update(resource_id, {session_id, authorization_token})`.